**How does my MCP server announce that it has tools?**

It declares a capability. Model Context Protocol (MCP) version 2026-07-28 states that any server supporting tools MUST declare the `tools` capability, which looks like this:

```json
{
  "capabilities": {
    "tools": {
      "listChanged": true
    }
  }
}
```

The `listChanged` field tells clients whether the server will emit notifications when its list of available tools changes; the value `true` above says that it will. Declaring `tools` also brings an obligation: the server MUST then answer `tools/list` requests, the method clients use for discovery, with the tools currently available to the requesting client.